# How to take a baseline for an app that handles images and files

Hill-climbing measures each change to a Claude-powered app against a starting point, called the baseline. These steps suit apps whose conversations include photos, PDFs or other non-text content.

**1. Sort out payload handling first.** The runner saves each case's transcript as a trace file. Keep raw base64 and binary blobs out of it, since they swell the file and display as noise. Save each payload as a separate sidecar file.

**2. Reference payloads in place.** Where an image appeared in the turn, insert `![](<path from flow root>)`. For any other binary, insert a markdown link. The report then renders a thumbnail, and the analyzer subagent that later studies train traces can open the actual file. Use a bare placeholder such as `<[binary: 12kB]>` only when a payload genuinely isn't worth keeping.

**3. Capture the environment fingerprint.** It has five parts:

| Part | Example of what would change it |
|---|---|
| Repo commit | A merge lands |
| Lockfile hash | A dependency is updated |
| Local patches or stubs | A service is stubbed out |
| Disabled tools | A tool is switched off |
| Model id | A different model is selected |

**4. Run the unmodified app on everything.** Cover the full eval set, not one split, at the chosen rep count (repetitions per prompt).

**5. Record the result in two places**, `baseline/` and `_state.json`, with the fingerprint alongside it.

**6. Re-verify the fingerprint before each round's run.** If it differs, the comparison is broken, and these steps have to be repeated to produce a new baseline.